Anthropic's study of Claude Cowork usage, published as "How people are using Claude Cowork," rested on a sample of 1.2 million anonymized and aggregated sessions. The sessions came from more than 600,000 organizations and were gathered between May 11 and 31, 2026. An automated system classified each sampled session into a taxonomy of 20 categories of work.